**In Anthropic's Claude Code Level 1 workshop, am I right that you get Claude Code oriented in the repo before writing down any team rules?**

That's the order. The "set the context first" step of "Claude Code, Level 1: From Ticket to Pull Request" has three parts. Attendees clone the repo, which is a fintech merchant console they haven't seen before. Next they have Claude Code map it. Then they set up a CLAUDE.md, a file containing their team's standards. So the mapping comes before the standards file, and both come before any planning or building. A CLAUDE.md that attendees wrote themselves is one of the things Anthropic says they leave the workshop with.